# A cache entry that would expire too soon

Warming Claude's prompt cache helps only if the entry survives until the follow-up request runs. An ephemeral entry written during asynchronous batch processing would likely be gone by then. The Message Batches API therefore answers `max_tokens: 0`, the cache pre-warming setting, with a validation error. The smallest value a batched request can carry is this one:

```json
{ "max_tokens": 1 }
```